The chart index of the initiating-coverage skill (equity-research plugin, Anthropic's financial-services repository) includes nine required charts on the stock and its financial performance:

- chart_01: stock price performance over 12–24 months
- chart_02: revenue growth trajectory
- chart_03: revenue by product
- chart_04: revenue by geography
- chart_10: gross margin evolution
- chart_11: EBITDA margin progression
- chart_12: free cash flow trend
- chart_13: operating metrics dashboard
- chart_14: Bull/Base/Bear scenario comparison

These nine count toward the 25 required charts that Task 4 (Chart Generation) produces.